**Delegating web work while keeping your own tabs**

Someone who wants Claude to visit sites, click through pages, and complete forms doesn't have to surrender the tabs they're working in. Claude Desktop can do that browsing in a browser that appears next to the conversation, with Claude's activity visible as it happens. This feature is called the built-in browser. An account signed in there remains usable in later tasks, so each login deserves some thought beforehand.